**Q: I activated my admin role through PIM, went to Integrated apps, and deploying Claude for Outlook fails. Permissions look fine. What gives?**

This is a known Microsoft issue, tracking ID 11126536. The Integrated apps page in the Microsoft 365 Admin Center does not recognize roles activated through Microsoft Entra Privileged Identity Management (PIM), so the deployment fails even though your role is active. Work around it by deploying from an admin account that has the required role assigned as permanently active instead of PIM-eligible. In the meantime, individual users are still able to install Claude for Outlook for themselves from its Microsoft AppSource listing.